A grant-proposal assistant puts unfinished Claude jobs into a retry queue that drains only on weekdays. Jobs that stopped on Friday evening can't be continued on Monday morning.

The queue holds tokens from Resumable Messages, the Claude Platform beta (header `resumption-2026-10-08`) for continuing a stopped turn. These tokens have fixed lifetimes:

| Token | Lifetime |
|---|---|
| Resumption token | 24 hours after the response that returned it |
| `available_on_other_model` token | 5 minutes |

A Friday evening token has therefore expired by Saturday evening. The developer should record when each response arrived and schedule the resuming request inside the 24 hours, which means draining the queue on weekends too. An `available_on_other_model` token needs separate handling: with only 5 minutes available, it should be used right away instead of waiting in a slow queue.